Switching **ID token signing algorithm** between ES256 and RS256 for a Sign in with Claude (beta) app in the Claude Console applies to sign-ins and to refreshes alike. Two things stay as they were: the `sub` claim in the ID token does not change, and the app's refresh tokens are not revoked.